Forty-nine messages and one outcome definition would fit the count limits for seeding a new Claude Managed Agents (beta) session, but one message and two outcome definitions would not. The first list reaches the 50-event maximum exactly and contains a single `user.define_outcome`. The second is short, yet its duplicate `user.define_outcome` makes session creation fail with a 400. These rules belong to `initial_events`, the create-time array that accepts `user.message` and `user.define_outcome` events and nothing else.